**Got `workflow_run.status_ended`. What comes next on the session?**

Usually more `running`. When a dynamic workflow run (a multi-thread job started by the agent) ends in a Claude Managed Agents session (beta), the agent takes a turn on the run's ending notice, and the session normally stays `running` through that turn.

The order isn't guaranteed, so handle the exceptions. An idle with `requires_action` or with `retries_exhausted` can arrive before the agent's turn. An interrupt you sent, or the session's budget, can also hold the notice. If your code waits for the agent's reaction to the run's result, allow for those cases instead of assuming the turn follows immediately.